A front-end developer has to draw alert banners for an inbox assistant. She needs to know which fields arrive with each alert, and what to show when the script's author didn't say how urgent it is.

The assistant is built on the email-agent demo in Anthropic's claude-agent-sdk-demos repository, where listeners are TypeScript scripts that react to email events. When a listener calls `context.notify(message, options)`, `ListenersManager` invokes the notification callback given to its constructor with this object:

```typescript
{
  type: "listener_notification",
  listenerId: listenerConfig.id,
  listenerName: listenerConfig.name,
  priority: options?.priority || "normal",
  message,
  timestamp: new Date().toISOString()
}
```

She can use `listenerName` as the heading, `message` as the body and the ISO-format `timestamp` for the time. The `priority` is `"low"`, `"normal"` or `"high"`, and it defaults to `"normal"` when the options don't set one, so the field always has a value.